A private Kubernetes cluster that the public internet cannot reach can still federate with the Claude API: you upload its public key set using `inline`. A provider that publishes `/.well-known/openid-configuration` at its issuer URL fits the default, `discovery`, and a known JWKS endpoint can be named directly with `explicit_url`. These are the three values of the JWKS source, the Workload Identity Federation issuer setting that supplies Anthropic with keys for checking JWT signatures.